During a dependency audit at a media archive, Ingrid finds helper functions wrapped around version 0.5.0 of the Anthropic Python SDK. One reads non-text responses in slices, and another converts Pydantic objects to dictionaries before each request to Claude. She wants to know whether an upgrade makes them unnecessary.

Version 0.6.0 of the Anthropic Python SDK, released on 2023-11-08, covered this ground with four client changes. It allowed binary returns, meaning responses delivered as bytes. It added support for passing a chunk size for binary responses, which sets how large each piece is when the bytes are read. It improved file upload types. It also supported passing BaseModels, Pydantic's data model objects, to request params at runtime. After moving to at least 0.6.0, Ingrid can test replacing her slicing helper with a chunk size and passing her models directly.